**Does Anthropic issue the "client assertion," and is it just my federation JWT under another name?** I assumed I'd download it from the Claude Console.

**Answer:** It comes from your own identity provider. In Linked billing (beta on the Claude API), the client assertion is a JWT issued for your app's **Expected audience**, and it's used on requests to `auth.claude.com`.

The federation JWT is a separate credential, part of the federation settings that SDK and CLI code uses for your operator service account. The two tokens usually need different audiences, so keep them in separate files. Point `CLIENT_ASSERTION_FILE` at the client assertion and `ANTHROPIC_IDENTITY_TOKEN_FILE` at the federation JWT. What you take from the app's Claude Console page is the client ID and redirect URI.